**A one-time prompt about switching modes in Claude Code**

A Claude Code user on a Pro, Max, or Team plan who picked their own default mode might be asked, a single time, whether they want to switch. Users with a pinned default are unaffected and keep what they have. Both cases come from the same change announced by Anthropic: beginning August 14, new sessions on those plans run in auto mode, which becomes Claude Code's default mode there.